**MCP tunnels on Claude Platform: the parts and where they run**

An MCP tunnel lets Anthropic's back end reach Model Context Protocol (MCP) servers that live in a private network, and it does so without any inbound port being opened. The connection starts from inside your network and goes outward. On Claude Platform the feature is in research preview, and you request access at https://claude.com/form/mcp-tunnels.

Your side of the arrangement is the *tunnel stack*: two containers, the proxy and cloudflared, running inside your network. A stack attaches to exactly one tunnel. For availability, you can replicate it across hosts.

The two containers divide the work. cloudflared, Cloudflare's open-source tunnel connector, handles transport. It opens the outbound-only connections to the tunnel edge, which is the set of Cloudflare servers it dials, and it carries encrypted traffic between that edge and the proxy. It hands requests to the proxy on `localhost:8080`. cloudflared has no relation to a Managed Agent.

The proxy is Anthropic's routing component, and it has three jobs. It terminates inner TLS, the encrypted session that spans Anthropic's back end and the proxy. It checks that upstream IP addresses fall within an allowed range. It then routes each request by hostname.

The destination of that routing is an *upstream MCP server*, meaning an MCP server in your private network that the proxy forwards to. Every upstream is exposed as one subdomain under your tunnel domain. A team with a ticketing MCP server and a search MCP server behind one tunnel would have two subdomains under the tunnel domain, one for each upstream.